Two product managers asked the same chat bot where users drop off during onboarding and received different stage lists, a cluttered chart and a rambling explanation. Their analytics lead wants to know what to write down to fix it.

In Anthropic's Claude Tag analytics deployment in Slack, three skills (markdown instruction files) address these problems. The funnel analysis skill holds canonical stage definitions for key product funnels so that answers stay consistent from one response to the next. The charting skill sets visualization conventions: which chart type fits which question, color palettes, and when a table is clearer than a plot. The analytical writing skill gives the structure for a finding, which is TL;DR first, then number, mechanism and caveat, and sets a level of hedging appropriate to the degree of confidence.